# Claude Security: how a vulnerability moves from scan to fix

Claude Security is a beta capability built into Claude.ai and available to Claude Enterprise accounts. It exists because most engineering teams have neither the reviewer-hours nor the skills to spot sophisticated vulnerabilities in every change. It watches codebases continuously, follows each finding until it is fixed, and proposes targeted patches that people review and apply. Anthropic's full family of models powers it, Claude Mythos included, and no Cyber Verification Program access is required.

**Baseline.** Work begins when someone creates a Project, which is a set of repositories that also serves as the unit of access control and billing. Claude reads the code, writes a threat model, and runs a deep baseline scan. That scan may take several minutes or hours, depending on the size of the repositories, and the person who started it can leave the page while it runs.

**Continuous scanning.** After the baseline, Claude checks for new commits and keeps scanning for vulnerabilities.

**Findings.** Open findings are listed on the Project's Findings tab. Each one gives the vulnerability type, severity, affected file and line, a description, the evidence and reasoning behind it, and a suggested fix. A reviewer with questions can ask Claude about a finding in the Project's chat. The recommended order is highest severity first.

**Fixing.** The "Fix" button on a finding opens Claude Code to fix that specific vulnerability. Claude compares open findings with the code that changed and marks a finding fixed when the fix lands. That status is not permanent: if Claude later finds the issue again, the finding reopens automatically.